**The container is dead, but its token isn't**

A real-estate listing site stopped the sandbox of a photo-tagging agent that had run hostile code. The team lead asks how to end the token that the worker used for that session.

On self-hosted Claude Managed Agents, an administrator does this by force-stopping the session's work item, its entry in the environment's queue. That call ends the worker's token for the session. In the Python SDK it sits under `client.beta` and takes the IDs of the session and its environment:

```python
client = Anthropic()

work = client.beta.environments.work.stop(
    "sesn_local_011CZkZAtmR3yMPDzynEDxu7",
    environment_id="env_local_01595EKxaaTTGwwY3kyXdtbs",
    force=True,
)
print(work.state)
```

Check that the printed state is `stopped`. If the session was deleted, the call gets a `404` error. This step follows stopping the sandbox and comes before revoking and replacing credentials.